**A long agent loop outgrows its history: what to do with the thread**

After many turns, an agent may want a summary to stand in for its early history. If the conversation lives on a Claude API message thread (beta), no request can edit those early turns, because later requests only add messages to the end. The way forward is to leave the old thread and open a new one built on the summary, written either in your application or by the API at a token threshold. Starting over from a summary like this is how compaction works for message threads.